One credential covers both directions of Git traffic for a mounted repository in Claude Managed Agents (beta): pulling the code into the sandbox and pushing commits out. You hand it over when the session is created, and no API response returns it. In Python, it is the `authorization_token` key of a `github_repository` resource passed to `client.beta.sessions.create`:

```python
repo = {
    "type": "github_repository",
    "url": "https://github.com/org/repo",
    "mount_path": "/workspace/repo",
    "authorization_token": "ghp_your_github_token",
}
session = client.beta.sessions.create(
    agent=agent.id,
    environment_id=environment.id,
    resources=[repo],
)
```